**Q: One of our Claude for M365 telemetry events showed "8 GB" next to a memory band. What is that, and why is it blank on our Macs?**

That is the usage event the add-in sends when the browser cannot copy a conversation into storage. It holds two memory figures. One is the device's RAM as the browser rounds it, such as 8 GB. The other is the most memory the browser allows the add-in's scripts to use, reported in 1 GB bands that run from under 1 GB to 4 GB or more.

Only Chromium-based browsers report these values, and that includes the WebView2 runtime used by Office on Windows. Other browsers, including the one Office uses on Mac, do not, so the event lists both figures as unknown there.